The `url` image source in Claude's Messages API refers to an image hosted online. Its `source` object holds the type and the address, and the question goes in a text block after it. This source is unavailable on Amazon Bedrock and on Claude Models on Google Cloud (Google managed). A Python SDK call looks like this:

```python
client = anthropic.Anthropic()
message = client.messages.create(
    model="claude-opus-5-6",
    max_tokens=1024,
    messages=[
        {
            "role": "user",
            "content": [
                {
                    "type": "image",
                    "source": {
                        "type": "url",
                        "url": "https://platform.claude.com/docs/images/vision-example.jpg",
                    },
                },
                {"type": "text", "text": "Describe this image."},
            ],
        }
    ],
)
```